**`display_name` on External Storage**

`display_name` is an optional body parameter of Create External Storage, the Claude API's beta method for registering a bucket in the organization's own cloud account (`anthropic-beta: efs-2026-10-01`). It is a human-friendly name of at least 1 and at most 255 characters. When none was set, the returned External Storage object shows `display_name` as null.

```json
{
  "provider_config": {
    "type": "aws",
    "account_id": "111122223333",
    "bucket_name": "acme-safety-retention",
    "region": "us-east-1"
  },
  "display_name": "Acme production bucket"
}
```